**I heard a story about Opus 5.5 spotting an error in a hedge-fund-type firm's own instructions. Did that really happen, and who said it?**

The account comes from Frank Corrao, who leads central equity quant research engineering at the investment firm Walleye Capital, and Anthropic quoted him on November 12, 2026. Corrao said that at higher effort settings, Claude Opus 5.5 "detected that the minute indexing in our own instructions was off by one and corrected for it, noting that this would cost it points with the grader." He added: "It was right, and no model we've tested had caught and acted on that before." His claim is tied to higher effort settings and to the models his firm had tested.